When Anthropic has verified a developer's identity, a plugin from that developer can appear in the Claude marketplace under the Verified developer tier. The marketplace explains the label this way: "Verified plugins come from developers whose identity Anthropic has verified." One plugin carrying this tier is Pagespool's tool for printable crosswords, named Crossword Puzzle Maker.